Throttling code that tracks one combined token count per minute reflects how the Claude Messages API worked before November 20, 2024. On that date Anthropic replaced the single tokens per minute rate limit with a pair of new limits. A client pacing its requests then had two quantities to watch, known as the input tokens per minute rate limit and the output tokens per minute rate limit.